"How to scale agentic coding across your engineering organization," an Anthropic guide for teams adopting tools like Claude Code, tells developers to use specific technical language instead of vague terms when prompting. It contrasts two requests about performance. "Optimize the database query to reduce response time from 2 seconds to under 500ms" beats "make it faster." The stronger version names the component to change, the current response time and the target.